`workforce_management:read:admin` is a classic Zoom OAuth scope whose description is "View workforce management information". It is listed under the `workforce_management` category, as that category's single entry, in the classic OAuth scopes reference of the Zoom plugin. That plugin, which helps Claude plan, build and debug Zoom integrations, is kept at `partner-built/zoom-plugin` in Anthropic's knowledge-work-plugins repository.